**We support both browser use and computer use. Can one constant cover the message we send for actions that never ran after an error?**

You need two, because the browser use tool has a halt text of its own. For Claude's computer use toolset (`computer_toolset_20260801`), once an action fails in a batch, meaning a response with several `tool_use` blocks, each later action in that batch is left unrun and answered like this:

```json
{
  "type": "tool_result",
  "tool_use_id": "toolu_01Xf5W1sD8Q9aBcJ7kLmN2pQ",
  "toolset_name": "computer",
  "is_error": true,
  "content": "Not executed: an earlier computer action in this turn failed."
}
```

Use that `content` string exactly, final period included. It applies only to skipped actions. The action that actually failed gets `is_error: true` with your own description of what went wrong.